Setting up the OpenTelemetry SDK, writing custom instrumentation and getting data sent to Honeycomb are handled together by one skill in the Honeycomb plugin for Claude. Requests worded as "add tracing", "add custom spans", "set up OpenTelemetry" or "instrument my app" match its trigger phrases. The name of the skill is `otel-instrumentation`.